A build engineer ran Claude Code from a nightly script and showed its progress on a dashboard. She wanted the dashboard to receive output as a stream, and she had been considering a home-made wrapper that polled a log file.

Print mode, Claude Code's non-interactive mode selected with `-p`, gained what she needed in version 0.2.66, released on April 17, 2025. That release added streaming output to print mode through the `--output-format=stream-json` option:

```bash
claude -p --output-format=stream-json
```

Her script could read the streamed JSON and pass it to the dashboard, so the polling wrapper was never written. She added a setup check that the build machine had version 0.2.66 or later, using `claude --version`.